# How to page through Plugins API lists from a shell with cURL

cURL has no list iterator, so a shell script that reads from the Plugins API (Claude Enterprise organizations only) follows cursors on its own. The same holds for the PHP SDK. The iterators in every other SDK request further pages while `next_page` is set, and the CLI does so too unless it runs with `--format raw`.

1. Choose `limit`. It defaults to 20 and cannot go below 1. Plugins, installation settings, and shares allow up to 100 rows per page, and versions and marketplaces allow up to 1,000.
2. Send the first request with no `page` parameter. It returns at most `limit` rows and a `next_page` cursor.
3. Copy that cursor into `page` exactly as received. It is opaque, so never decode, alter, or assemble one.
4. Finish only when `next_page` is `null`.

The script assumes `API_BASE`, `ADMIN_KEY` (an Enterprise Admin API key with `read:plugins`), and `API_VERSION` are already set, and it omits error handling.

```bash
cursor=""
n=0
while :; do
  n=$((n + 1))
  curl -sG "$API_BASE/v1/organizations/plugins" \
    -H "x-api-key: $ADMIN_KEY" \
    -H "anthropic-version: $API_VERSION" \
    --data-urlencode "limit=100" \
    ${cursor:+--data-urlencode "page=$cursor"} \
    -o "page-$n.json"
  cursor=$(jq -r '.next_page // empty' "page-$n.json")
  [ -z "$cursor" ] && break
done
```

The loop never counts rows. List plugins may hand back fewer than `limit` rows, or none at all, and still supply a cursor, so breaking on a thin page would drop plugins. Because every list runs from newest to oldest, the ones lost would be the oldest. To read a version history, change the path to `/v1/organizations/plugins/{plugin_id}/versions` and raise `limit` as far as 1,000.